An IT administrator at a logistics company deployed Claude for Excel through Amazon Bedrock, because the company routes its AI traffic there. She wants to change which models the planners can choose, so she edits the model access settings in Claude.ai. Nothing changes in the add-in.

She is adjusting the wrong place. When Claude for Excel connects through Amazon Bedrock, Google Cloud Vertex AI, Microsoft Foundry, or an LLM gateway, the available models come from that platform and from the admin's configuration. The Claude.ai model access settings do not decide the list in that setup.

To change what the planners see, she works with what Amazon Bedrock makes available and with her own configuration of the deployment. The organization's Claude.ai model access settings, where a model appears only if a user's role permits it, are the ones that matter when the add-in is not connected through such a platform.